**We want ten people to try Claude Desktop through the Enterprise Admin Console, then open it to the whole company later. How should we add users at each stage?**

For the pilot, leave the default **Invite only** setting in place. With it, only the people you invite can join the organization, so you invite your ten testers and nobody else gets in. For the wider rollout, move to JIT or SCIM provisioning. These options let people join at their first sign-in or sync them from your directory, so you no longer invite each person individually. If you intend to use single sign-on, which is recommended but optional, set it up before you invite users.